**Syntax validation functions in code-based grading**

Syntax validation functions are the Python helpers behind the code grader in the Claude Academy course "Claude with Google Cloud's Vertex AI". There are three of them, for JSON, Python and regex output, and all follow one pattern. Each calls `text.strip()` on the model's output and tries to parse the result as its format. Successful parsing returns a perfect score of 10, and a parsing error returns 0. The JSON version shows the pattern:

```python
import json

def validate_json(text):
    try:
        json.loads(text.strip())
        return 10
    except json.JSONDecodeError:
        return 0
```